**A shared helper that doesn't suit every model**

At a car-rental company, one internal library builds every Claude API request and always adds schema enforcement. A new damage-report feature will use Claude Mythos 5.1, and the company's account is a CMEK organization. The developer wonders whether the helper can be reused untouched.

It needs a branch. In a CMEK organization, structured outputs are not available for Claude Fable or Claude Mythos models. That covers both features: strict tool use (`strict: true`), which holds tool inputs to their schemas, and JSON outputs (`output_config.format`), which control the response format.

For those models, the helper should leave `strict` off every tool definition and leave `output_config.format` out of the request. The application then validates the output in its own code, checking each damage report and each tool input against the expected schema before using it.